When a delivery to your HTTPS endpoint fails, Claude Managed Agents can try the same event again after a pause of 5 to 120 seconds, set by exponential backoff with jitter. Each event gets at most three tries at each endpoint. If the response was one that causes the endpoint to be disabled automatically, no further try follows. Together these rules make up the retry policy for Managed Agents webhooks.